A machine learning engineer at a shipping company inherited three aging components: a model trained to spot names in freight documents, a second model that labels how those names relate, and a file of hand-written rules for merging duplicates. Every time the documents change, all three need attention. That was the traditional price of a knowledge graph: a domain-specific named-entity recognizer, a relation classifier and entity-resolution heuristics, all maintained as data shifted. The Claude Cookbook guide "Knowledge graph construction with Claude" replaces each stage with a prompt to Claude. In its Python pipeline, `claude-haiku-5-5` extracts typed entities and relations through structured outputs without any training data, and `claude-sonnet-5-5` performs entity resolution, the step that merges different names for the same thing.